Priya, a junior developer, has inherited a project written in more than one programming language. One function crashes on certain inputs, another part makes no sense to her, and she still owes her team a small new utility by Friday. She has been hopping between forum threads for each language.

Claude is a good fit, since coding is one of its greatest strengths and it performs strongly on real-world coding tasks. It can help write, debug and explain code across multiple programming languages, which matches her three problems. Priya can share the crashing function with its error message and ask Claude to help debug it, share the confusing part and ask for an explanation, and describe the utility so that Claude helps her write it. Switching languages between those requests does not require switching assistants.